An independent test of a finished binder panel comes from a structure predictor that was kept out of the design session. For roughly half a GPU-hour, the final designs and the controls are refolded with that predictor at the user's request to Claude. The outcome is recorded in section 1 of the dossier, the section on binding evidence beyond the objective, and disputed designs are removed from the panel. In the Binder Gauntlet guide for the binder-gauntlet skill (anthropics/life-sciences), this is the held-out check, step 6 of Route A.